To narrow what a compromised agent can reach, an organization can put each agent in a container whose capabilities are restricted, cut down the volumes it mounts and the network access it has, and pick a container runtime, gVisor being the example given, that filters system calls further. Anthropic's Zero Trust guide for AI agents groups these measures as a sandboxed execution environment for each agent, and lists them as the Enterprise tier of resource boundaries, one step above Foundation-tier identity-based isolation.